**Q: I'm not an admin. An agent I built got paused on our self-hosted Claude Managed Agents server, `paused_by` says `"api_key_id": "server"`, and no admin touched it. Why can't I unpause my own agent?**

That value means the pause request was sent with the server API key, and the server treats that key as an administrator. No human administrator has to be involved for the pause to count as an administrator's pause.

Under the built-in roles, a pause set by an administrator can be lifted only by an administrator, and having created the agent doesn't change that. Ask an administrator to unpause it. Anyone who plans to pause with the server API key should expect the same result: with the built-in roles, non-administrators won't be able to lift that pause.